**"Either one is fine" is too loose**

A greenhouse climate-control vendor added ML-DSA-65 support to its own log verifier. The current rule passes a snapshot if any one known signature is valid, and a colleague questions whether that is sufficient.

The rule needs tightening. Checkpoints of the beta Access Transparency transparency log, which are signed commitments to all entries so far, have both an ECDSA and an ML-DSA-65 signature when served from February 5, 2027. A self-maintained verifier that supports ML-DSA-65 should require that signature too, on top of the ECDSA one.

There is one allowance. Before February 12, 2027, accept a checkpoint that comes without the ML-DSA-65 signature. The vendor's logic thus tolerates a missing ML-DSA-65 signature before February 12, 2027, and requires both signatures from then on.